An artifact in Claude Code is a live web page of a session's work, created on request. The user asks the session for an artifact, or just asks for something visual, and Claude Code builds the page and gives back a link. As Anthropic described on June 18, 2026, the link opens in a browser or the desktop app, the page is shared from its header, and updates publish to the same URL automatically.